**Go SDK, self-hosted Managed Agents, container per session. `HandleItem` wants a context. Which one, and can the options be empty?**

Give it a context that is cancelled on interrupt and SIGTERM, built with `signal.NotifyContext`. An empty `environments.HandleItemOptions{}` works, since the worker falls back to the forwarded `ANTHROPIC_*` environment variables for the session, work and environment IDs, and to `ANTHROPIC_WORK_SECRET` for the per-session secret.

```go
ctx, stop := signal.NotifyContext(ctx, os.Interrupt, syscall.SIGTERM)
defer stop()

environments.NewEnvironmentWorker(client, environments.EnvironmentWorkerOptions{
    Workdir: "/workspace",
}).HandleItem(ctx, environments.HandleItemOptions{})
```

`HandleItem` doesn't poll; it services a single work item that was already claimed. The signal-aware context is how a Claude Managed Agents worker in Go learns to shut down: it installs no signal handlers, and only a cancelled worker, not a killed one, still uploads changed memory files.